After a moderation request to the Claude API returns, the JSON verdict is still a string inside one of the response's content blocks. Python SDK code gets at it in two steps. It first scans `response.content` and takes the earliest block of type `"text"`:

```python
text_block = next(block for block in response.content if block.type == "text")
```

It then parses that block's string into a dictionary:

```python
assessment = json.loads(text_block.text)
```

So `next(...)` does the locating and `json.loads` does the parsing.